**If I switch on dynamic workflows in Claude Managed Agents, must I delete my agent's roster first? I spent a week tuning it and had understood that the two conflict.**

Keep it. The roster, the set of agents your agent works with, and dynamic workflows are not mutually exclusive. Dynamic workflows let the agent run many agents in phases as a background workflow run, and `workflows: {type: "enabled"}` can be combined with a roster. One `multiagent` object can carry subagents and workflows together:

```
multiagent: {type: "multiagent_20261001", subagents: {...}, workflows: {type: "enabled"}}
```

Add the system-prompt line that says when to start a run as well. An update that changes the agent creates a new version, and sessions already running keep the version they are pinned to.